A general counsel at a logistics firm is tempted to rush through setup of a regulatory monitor, accepting whatever defaults it offers. He has seen alert tools before that buried him in noise, and he asks whether the setup answers really change anything.

They do, because every digest, diff and gap report in Anthropic's regulatory-legal plugin reads from the configuration that the `/regulatory-legal:cold-start-interview` setup writes. According to the cold-start-interview skill, a generic configuration produces generic output: a default watchlist, a default materiality threshold, and a digest that treats every agency speech like an enforcement action. Materiality here means what counts as important enough to report. The skill says that naming the regulators he actually watches and defining "material" for his company separates "a regulatory AI tool" from "a tool that sends signal instead of noise," and that more specific answers make digests quieter and more useful.